**For a branded healthcare consult app on Android, is it sensible to ship Zoom's standard meeting interface first and customize afterwards?**

Yes, that is the order laid out by the Android Meeting SDK skill in the partner-built Zoom plugin for Claude. Its "Branded healthcare consult" scenario says to start from the default UI, and the reason it gives is reliability. Custom UI is then phased in for two purposes: constrained controls and guided workflows. So even though the app is meant to carry its own brand, the plugin's plan does not open with a custom interface. The plugin is in the anthropics/knowledge-work-plugins repository on GitHub.